`CLAUDE_CODE_DISABLE_MODEL_ACCESS_FALLBACK` is a Claude Code environment variable, available in v2.1.285 or later, that concerns a provider refusing the session's model. In that case Claude Code can switch to a model that it picks itself, and setting the variable to `1` stops the switch.

```bash
export CLAUDE_CODE_DISABLE_MODEL_ACCESS_FALLBACK=1
claude
```

One fallback remains even with the variable set: Claude Code still falls back during the startup model checks on Amazon Bedrock and Google Cloud's Agent Platform.